A sales-email assistant vendor hears from its client that the bucket setup ran cleanly. The developer goes to pick that bucket for the client's workspace in the Claude Console and finds that it can't be selected. He had closed the connection dialog box days earlier.

One step remains for a customer's bucket under Enterprise Frontier Safeguards (EFS), in beta on Claude Platform. In the Console, the bucket can't be selected for a workspace until the setup test passes. Because he closed the dialog box, he clicks **Finish setup** beside the bucket, then clicks **Test setup**. With the Admin API, he would activate the bucket in the same way as one of the vendor's own. Either action comes after the customer confirms that they ran the setup, and for Google Cloud Storage, after a further 10-minute wait.